**Getting one cost figure per day from the Admin API**

A single day's Claude API cost has to be added up, since each day holds a list of results and not one total. The Claude Cookbook sums every `amount` in that list and labels the total with `bucket["starting_at"][:10]`, the date portion of the timestamp. Those days are the time buckets in the `data` list, and their entries are the `results`, in the response of Anthropic's Admin Cost API (`cost_report`). This Python code maps dates to minor-unit totals from the parsed JSON `response`:

```python
daily = {
    bucket["starting_at"][:10]: sum(float(r.get("amount", 0)) for r in bucket["results"])
    for bucket in response["data"]
}
```